After switching her ski-resort snow-report generator to a call that exposes headers, a developer is unsure how to get back to the ordinary reply object that the rest of her Python code expects. She considers decoding the response body by hand.

The Anthropic Python SDK makes that unnecessary. One Claude API call made through `.with_raw_response` supplies both things in three steps: create the raw response, read a header from it, and call `parse()`.

```python
raw = client.messages.with_raw_response.create(
    model="claude-opus-5-6",
    max_tokens=1024,
    messages=[{"role": "user", "content": "Hello"}],
)
print(raw.headers.get("request-id"))
message = raw.parse()
```

The `message` variable now holds the `Message` object that `messages.create()` would have returned, so the code that formats the snow report works on it unchanged.